**Telling which button was clicked in Zoom Team Chat**

Replying correctly to a click means knowing which button the user pressed. The sample bot in the Zoom plugin's Team Chat guide (anthropics/knowledge-work-plugins) gets that from `actionItem.value` and recognizes `option_a`, `option_b` and `cancel`. An unrecognized value still gets an answer:

```javascript
default:
  await sendTextMessage(toJid, accountId, `Unknown action: ${actionItem.value}`);
```

Alongside `actionItem`, the click payload includes `userName` for the log line, plus `toJid` and `accountId` for sending the reply. Zoom delivers it under the event name `interactive_message_actions`, which the bot hands to `handleButtonClick`.